A new systems administrator, Hana, has been handed a compliance API key and asked for a list of the company's Claude organizations by lunchtime. She would rather run one terminal command than write a program.

A single `curl` call to the Compliance API's List organizations endpoint does the job. Hana stores the key in the environment variable `ANTHROPIC_COMPLIANCE_API_KEY` and runs:

```bash
curl https://api.anthropic.com/v1/compliance/organizations \
    -H 'anthropic-version: 2026-10-21' \
    -H "Authorization: Bearer $ANTHROPIC_COMPLIANCE_API_KEY"
```

The call is a GET request to `/v1/compliance/organizations` on `api.anthropic.com`. It authenticates by sending the compliance API key as a bearer token, which means the key follows the word `Bearer` in the `Authorization` header, and it sets `anthropic-version` to `2026-10-21`. A 200 response contains JSON listing the organizations under the parent organization, oldest first, with up to 1000 results by default.